**`ant apply` suddenly refuses to run for our Claude Managed Agents agent. Someone did call the update endpoint by hand last week. Related?**

That matches a known cause. `ant apply` syncs an agent from a version-controlled definition file, and any update made outside the files causes the next `ant apply` to refuse to run. A manual `POST /v1/agents/{id}` call is such an update.

In Managed Agents (beta), that endpoint is the usual way to change an agent's behavior, but agents managed with `ant apply` are the exception. For those, edit the agent's file and run `ant apply` again. Let the team know which agents are file-managed, so that prompt tweaks and new tools go through the file rather than through a direct update call.